# Review of a runbook for plugin failures in Anthropic's directory

A teammate drafted these steps for a plugin listed through the developer portal at claude.ai/directory/manage:

```text
When a version doesn't pass:
1. Push a fix to the tracked branch.
2. Wait for the directory to notice.
3. If we disagreed with the decision, appeal afterward.
```

**Step 1 needs a condition.** Pushing a fix to the tracked branch, the branch the directory watches, is the right repair when the version failed but the submission wasn't rejected. A rejected submission is no longer scanned and has to be resubmitted.

**Step 2 loses time.** After the push, select **Check for new commits** on the plugin's page, which checks right away. Otherwise the commit is found at the next scheduled check. The runbook could also mention the GitHub push webhook, which makes the directory check when we push. After submission, it is added with **Set up** under **Updates** on the **Settings** tab.

**Step 3 is in the wrong place.** An appeal belongs ahead of any fix.

* For a refused version, meaning one version was stopped, a successful appeal gets that version published. A new commit replaces the version, though, and the appeal then no longer applies.
* For a rejected submission, meaning the whole submission was stopped, the appeal must come before any edit or resubmission. After either, the rejection can't be appealed.

**Missing: how to appeal.** Add this sequence: open the plugin from **Submissions**, select **Appeal this decision**, say why the decision should change, write the statement, and select **Send appeal**. Anthropic's replies appear on the appeal's case page.

**Requested order.** Decide whether to appeal, check whether the submission was rejected, and only then push.